**Legal AI work so far and legal AI work next, as Anthropic's webinar frames them**

Anthropic's on-demand webinar "How legal teams put Claude to work" distinguishes between the work that legal teams had already given to Claude Cowork and the areas where it sees the workflow going next.

| | Work already under way | Where the workflow expands next |
|---|---|---|
| Tasks named | Contract review, redlining, extraction, drafting | Research, eDiscovery, matter management, and more |
| How Anthropic describes it | Reported use of Claude Cowork by in-house legal teams and law firms over the few months before the webinar | A forward-looking direction beyond contract review |

The first column is a report about the recent past. According to Anthropic, both firms and in-house departments had turned Claude Cowork on the document tasks that take up much of a working week. Redlining, one of the four, is the marking of proposed edits in a document.

The second column describes what comes next. Anthropic presents research, eDiscovery (electronic discovery) and matter management as areas that legal AI workflows move into after contract review, and its list is open-ended, closing with "and more."

The webinar also reviews what had changed recently, under three topics: new customer results, what leading firms and in-house teams are building next, and how the legal tech ecosystem is evolving around frontier AI.